**Q: Where are the agent configs in the commerce-agents retail example, and can I change how analysis runs?**

Both agent configs are in `api/agent_config.py` under `examples/retail` in anthropics/commerce-agents, and analysis is already turned on there. Two settings adjust it:

```bash
MERCHANT_ANALYSIS_CODE_EXECUTION=1
MERCHANT_ANALYSIS_MODEL
```

Setting `MERCHANT_ANALYSIS_CODE_EXECUTION=1` adds the hosted sandbox. `MERCHANT_ANALYSIS_MODEL` overrides the model used by the analysis delegate. Neither one is what switches analysis on, since the retail configs already have it enabled; they add the sandbox or swap the delegate's model.